**Troubleshooting: Claude Sonnet 5.5 requests that fail or do not cache**

*Symptom: a 400 error on a request that sets sampling parameters.* Claude Sonnet 5.5 rejects `temperature`, `top_p` and `top_k`. Setting any one of the three returns a 400 error. Remove them from the request body.

*Symptom: a 400 error when switching thinking off.* Adaptive thinking, in which the model decides how much to think, is on by default on Claude Sonnet 5.5. The `"disabled"` thinking type is not accepted and produces a 400 error. To stop up-front thinking, send the lowest setting instead:

```
thinking: {type: "between_tools"}
```

This setting applies at `high` effort or below. Effort is the parameter that steers thinking depth, and on the Claude API its default for Claude Sonnet 5.5 is `high`, which is within that range.

*Symptom: a short prompt is not cached.* Prompt caching on Claude Sonnet 5.5 has a minimum cacheable prompt length of 512 tokens. Count the tokens in the prompt, because a shorter one is below the threshold.

*Check after moving between platforms: the model ID.* The identifier for Claude Sonnet 5.5 depends on where the request goes:

| Platform | Model ID |
| :-- | :-- |
| Claude API, Microsoft Foundry, Claude Platform on AWS, Claude Models on Google Cloud (Google managed or Anthropic managed) | `claude-sonnet-5-5` |
| Amazon Bedrock | `anthropic.claude-sonnet-5-5` |
| Amazon Bedrock (bedrock-runtime) | `global.anthropic.claude-sonnet-5-5` |